**Fill-in template: issuer and rule for an AKS workload on Entra Workload Identity**

Before a pod on Azure Kubernetes Service (AKS) can reach the Claude API with a Microsoft Entra token, Anthropic needs a federation issuer (the trusted tenant), a service account, and a federation rule (which tokens qualify and what they act as). The **Connect workload** wizard at `platform.claude.com/keys/workload-identity` creates all three through its **Microsoft Entra** tile. The Admin API accepts the same values.

```json
{
  "name": "azure-prod-tenant",
  "issuer_url": "https://login.microsoftonline.com/<TENANT_ID>/v2.0",
  "jwks": { "type": "discovery" },
  "max_jwt_lifetime_seconds": 7500
}
```

Complete this block once per tenant, since no two federated tenants share an issuer record. Discovery mode fits because Entra serves an OIDC discovery document at the tenant's issuer URL. The URL shown is for v2.0 tokens. In the wizard, move **Token issuer** to **v2.0 (login.microsoftonline.com)**; it opens on v1, a default meant for tenants whose existing registrations emit v1.0 tokens.

```json
{
  "name": "azure-inference-worker",
  "issuer_id": "fdis_...",
  "match": {
    "audience": "<APP_ID>",
    "claims": {
      "oid": "9f8e7d6c-1a2b-3c4d-5e6f-...",
      "tid": "<TENANT_ID>"
    }
  },
  "target": {
    "type": "service_account",
    "service_account_id": "svac_..."
  },
  "workspace_id": "wrkspc_...",
  "oauth_scope": "workspace:developer",
  "token_lifetime_seconds": 600
}
```

The blanks in the rule fall into two groups.

*Values compared with the Entra token:*
- `match.audience`: for v2.0 tokens, the client ID GUID of the audience app registration, copied exactly from a decoded token's `aud`.
- `match.claims.oid`: the managed identity's object ID.
- `match.claims.tid`: the tenant ID.

*References to Anthropic resources:*
- `issuer_id` begins with `fdis_`.
- `target.service_account_id` begins with `svac_`, next to `target.type` of `"service_account"`.
- `workspace_id` begins with `wrkspc_`.